The iMessage channel plugin for Claude Code has no token to save and no `.env` file. It reads the Messages database at `~/Library/Messages/chat.db` directly, so there is no credential to store. Its OS-level setup consists of two items: Full Disk Access, and a one-time Automation prompt that appears when the server first sends a message. The `/imessage:configure` skill is unable to check that Automation prompt.